**Honestly, the citations in Claude's web search responses look like clutter. Can't I strip them out and show only the answer?**

You would lose what makes the answer checkable. When an app renders the citations from Claude's built-in web search tool, users can verify Claude's sources and understand how it arrived at its conclusions. The citation system helps build trust because it shows the evidence behind Claude's responses. The Claude Academy course "Claude with Google Cloud's Vertex AI" describes the usual approach: place citations inline with links back to the cited material, and highlight the cited text. The citations arrive in the response as `CitationsWebSearchResultLocation`, the type that holds the specific text supporting Claude's statements.